A freelance SEO consultant is preparing a review for a client, a veterinary clinic. The client asked two questions: is the clinic becoming easier to find than it used to be, and what could it do about the rival clinics nearby?

Both fall within the capabilities of the Local Falcon MCP server, a plugin in the Claude marketplace that connects Claude to a Local Falcon account. For the first question, the server tracks visibility trends over time, with two tools:

```
listLocalFalconTrendReports
getLocalFalconTrendReport
```

`listLocalFalconTrendReports` lists trend reports, and `getLocalFalconTrendReport` retrieves one, which suits a question about change over a period rather than a single moment. For the second question, the Local Falcon server also supports researching competitors to identify strategic opportunities. Its marketplace listing names competitor intelligence among the areas that the plugin's 37 tools cover.